Knowing which contracts were billed, skipped or held, and why, is part of a billing run for one legal entity in Arfiti. From Claude, the Arfiti plugin carries out that run by executing the governed billing operation through the MCP tools, reading those outcomes and obtaining any usage that is missing. The skill responsible is named arfiti-billing in the plugin's marketplace listing.